**How does the Claude Go SDK distinguish "I want zero" from "I didn't specify" on an optional number?**

Through a wrapper type. Most optional primitive request fields in the Anthropic Go SDK are declared as `param.Opt[T]` with the `omitzero` tag. An untouched field stays out of the request, and a field that you assign is sent, even when the value inside is zero. Assign with a constructor: `anthropic.Int(int64)` for integers, `anthropic.String(string)` for strings. Writing `anthropic.Int(0)` puts an explicit `0` on the wire.

A tool definition shows both styles, with a plain `Name` and a wrapped `Description`:

```go
tool := anthropic.ToolParam{
	Name:        "get_coordinates",
	Description: anthropic.String("Returns latitude and longitude for an address."),
	InputSchema: GetCoordinatesInputSchema,
}
```

Here `GetCoordinatesInputSchema` is your own `anthropic.ToolInputSchemaParam` value.